**Q: I'm only adding a new optional argument to a resource in terraform-provider-anthropic. I believe that's safe under the review rules. Correct?**

Correct. The Anthropic Terraform provider's REVIEW.md treats additions as not breaking: a resource, data source, optional argument, computed attribute or accepted value. It also treats these as not breaking:

- widened validation,
- required made optional,
- replacement relaxed to an update,
- a deprecation that keeps the behaviour,
- behaviour reachable only through something new,
- a fix for what failed for everyone.

The last item has a limit. A fix that only moves the error earlier falls instead under the first allowed case, an error moved from apply to plan, whose conditions the pull request has to show are met.